**The `--allowedTools` flag**

`--allowedTools` lists the tools that Claude may use without a permission prompt in a non-interactive Claude Code run (`claude -p`). This command runs a test suite and fixes failures with four tools listed:

```bash
claude -p "Run the test suite and fix any failures" \
  --allowedTools "Bash,Read,Edit,Write"
```

Leaving a tool off the list doesn't block it, because calls to unlisted tools still run if they don't need approval.